`tunnel-gateway` is the proxy image in the current release of MCP tunnels for Claude Enterprise, filling the role that `mcp-proxy` has in the research preview's Helm chart 2. It ships with a second image, `tunnel-client`, which has no equivalent in chart 2. Anthropic's release workflow signs both current images along with the Helm chart. Helm, Argo CD, and Docker don't check those signatures, so the operator verifies them before each install or upgrade.